Runway has a stated next step for Runway Agent, its creative agent that uses Claude for reasoning: letting the agent carry jobs forward on its own. The company plans to begin with ads that refresh on a schedule. Anthropic's customer story on Runway describes this as a plan for what comes next, not as a capability that had already shipped.